A Specification Enhancement Proposal, or SEP, is a design document in the Model Context Protocol (MCP) project. It specifies a feature or a process and explains the rationale behind it. The author of a SEP carries two responsibilities beyond writing the text: building consensus around the proposal and recording dissenting opinions. The SEP process governs itself as well, so any change to how SEPs work requires a Process SEP.